The `"between_tools"` thinking type turns off up-front thinking. On Claude Sonnet 5.5, launched September 28, 2026, it took over the job that `"disabled"` did in code written for Claude Sonnet 5, so migrating code had to send this instead:

```
thinking: {"type": "between_tools"}
```

One condition came with it: the setting applied at `high` effort or below. This was listed among the ways Claude Sonnet 5 code could break on the newer model.